Harvey Intake is an artifact in the Claude for Legal gallery, which collects interactive tools, such as trackers and dashboards, for specific legal tasks. Anthropic's changelog names it as one of the artifacts that legal tech companies and law firms have built for the gallery. It is the only artifact from that group of builders that the changelog entry identifies by name.